A freelance ecommerce consultant named Devraj looks after several Shopify clients. In one week he is asked about a weak product page, a coupon that may be losing money and a popup idea. He wants to know whether a single toolkit spans that range.

Shopify Sales & CRO Skills - Automations.app, a plugin in the Claude marketplace, contains ten skills. Together they cover eight areas: Shopify Markets, conversion rate optimization (CRO), product pages, cart and checkout funnels, coupon profitability, gamified and exit-intent popups, signup forms, and email marketing.

Each of Devraj's three requests falls inside that list. The product page question matches product pages, the coupon worry matches coupon profitability, and the popup idea matches gamified and exit-intent popups. Among the ten skills are shopify-conversion-funnel-diagnostics, shopify-cro-experiments, shopify-discount-profit-calculator, shopify-email-automations, shopify-email-campaigns and shopify-embedded-forms.